Skills are probably the biggest thing people customize in an agent, according to Andrew Qu, Vercel's Chief of Software and builder of the skills.sh registry. Speaking with Anthropic about Vercel's agent framework eve, Qu said an agent's system prompt will be dense. Vercel's thinking, as he put it, is that the way people actually iterate on an agent is by adding and removing skills.